With several properties in one PHP class, position decides which of them a constraint affects. In this schema class for Claude's structured outputs (JSON responses that match a schema), the email format applies to `$replyTo` and leaves `$subject` alone:

```php
class Newsletter implements StructuredOutputModel
{
    use StructuredOutputModelTrait;

    public string $subject;

    #[Constrained(format: 'email')]
    public string $replyTo;
}
```

The Claude PHP SDK's pattern is to put `#[Constrained]` immediately ahead of the typed public property, inside a class that implements `StructuredOutputModel` and uses `StructuredOutputModelTrait`.